Reading `anthropic-workspace-id` is not limited to the Messages API. The raw-response accessors that expose this header on a Messages call also read it from other Claude API endpoints, the Claude Managed Agents APIs included. On the response that creates a Managed Agents session, the header lets you record which workspace the session belongs to. The Messages API form in Anthropic's Python SDK shows the accessor pattern:

```python
import anthropic

client = anthropic.Anthropic()

response = client.messages.with_raw_response.create(
    model="claude-opus-5-6",
    max_tokens=1024,
    messages=[{"role": "user", "content": "Hello, Claude"}],
)
workspace_id = response.headers.get("anthropic-workspace-id")
```